A recruiting tool asks Claude for candidate details as structured JSON and maps them to a `Person` class. After the developer switched the PHP call to streaming, the typed object disappeared: asking the finished message for its parsed result gives `null`.

This is expected behaviour in the Claude PHP SDK. On a message built by `MessageAccumulator`, the helper that assembles stream events into a complete message, `parsedOutput()` is `null`. The way to get a `StructuredOutputModel` such as `Person` is to decode the JSON in the message's text block and pass the resulting array to `fromArray()`:

```php
$message = $accumulator->message();

// $block is the text block of $message
$person = Person::fromArray(json_decode($block->text, true));
```

The `true` argument makes `json_decode` return an associative array. Before calling `message()`, the tool should check `$accumulator->isComplete()` to catch a stream that ended early.